To get a colleague following a Slack thread where Claude is working, invite that colleague yourself. Slack's invite-or-notify prompt for people outside a channel shows up only on messages you type, so a message posted by Claude never triggers it. Asking Claude to do the inviting won't work either: with Claude Tag, the product for tagging Claude in from Slack, Claude can't add anyone to a channel and has no say over whether a mentioned person receives a notification.